**I'm new to Claude Managed Agents and writing in Go. Can I block a few bad sites, or do I have to list every good one? What are the fields called?**

Both styles exist. With Claude Managed Agents (beta header `managed-agents-2026-04-01`), the agent toolset holds one config entry for `web_search` and one for `web_fetch`, and an entry takes one of two lists, never both. An allowlist, `allowed_domains`, confines the tool to the hosts you name. A blocklist, `blocked_domains`, names hosts the tool can never reach.

The spelling depends on the SDK language:

| Language | Allowlist | Blocklist |
| --- | --- | --- |
| Go, C# | `AllowedDomains` | `BlockedDomains` |
| Java, PHP | `allowedDomains` | `blockedDomains` |
| Python | `allowed_domains` | `blocked_domains` |

For a handful of unwanted hosts in Go, set `BlockedDomains` on the tool's entry in `Configs`.